Reviewing possible misuse as a platform under Enterprise Frontier Safeguards (EFS) relies on what the Cloud Storage bucket is configured to hold. For companies serving end customers through this beta feature on Claude models on Google Cloud (Google managed), the bucket can contain Safety Cases, flagged prompts and responses as readable text copies, and encrypted copies of prompts and responses known as records. The setting behind this is one line in `main.tf` that should stay in the file: `contents = "records_transcripts_cases"`.